Every data lookup in a prior authorization review, whether NPI, ICD-10, CMS Coverage or CPT/HCPCS validation, is supposed to be announced and then reported. A short notice ahead of the MCP or WebFetch call says which connector is used and what data is queried. A brief summary follows, for example "NPI MCP Connector completed successfully - Provider verified: Dr. [Name] ([Specialty])". The prior-auth-review-skill in Anthropic's anthropics/healthcare repository calls this requirement MCP Tool Call Transparency.